`user.interrupt` leaves the state of open dynamic workflow runs uncertain in Claude Managed Agents (beta). Sent without a `session_thread_id`, or naming the primary thread, it stops the agent's turn and ends no run. Beyond that, two outcomes are possible: the session's runs might pause, or they might keep running. The runs' events might not show which of the two happened, so a client should not treat the event stream as proof of either state.